Two requests stand behind every short-lived token that a self-hosted Claude Managed Agents server obtains for a model gateway through an OAuth exchange. The first goes to a callback of your own, reached over HTTP, which replies with a signed statement called an assertion (typically a JWT). The second goes to your OAuth token endpoint, which trades that assertion for an access token. The gateway gets the access token with the model call. To turn on this flow, give `inference.credentials.supplier` the value `oauth_exchange` in the server's settings file, then restart your servers.